A D3D surface that no longer matches the window is what a Zoom Meeting SDK Custom UI app on Windows gets if the window is resized and the video container is left alone, according to the partner-built Zoom plugin's example (anthropics/knowledge-work-plugins). The fix listed among its key gotchas is to update the container each time the window resizes. In the example's layout code, the current client rectangle from `::GetClientRect` goes to the container's `Resize()` method:

```cpp
// Resize container to fill window
pVideoContainer->Resize(clientRect);
```